The head of internal tools at an insurance firm notices that staff avoid software that forces them to memorize exact commands. He wonders how people will be expected to direct AI at work. Accenture gave its answer in Anthropic's 2026 State of AI Agents report, under the heading "Conversational interfaces will define enterprise AI." A conversational interface lets users interact with AI through natural dialogue rather than rigid commands. Accenture forecast that in 2026 AI agents will become essential enterprise tools, handling complex workflows and team collaboration at scale, and it named conversational interfaces as the key enabler of that change. Under this forecast, his colleagues would direct agents by talking through what they need in ordinary language. The claim is Accenture's prediction for 2026.